Before the first user logs in to an AI deployment, compliance and quality teams at a life sciences organization can sign off on governance frameworks that Anthropic's playbook supplies. Winning executive sponsorship, forming coalitions across functions and confronting scientific skepticism directly are treated alongside those frameworks. All of this sits in "Lay the foundation," the opening part of The Enterprise AI Transformation Guide for Life Sciences.